**Unit normalization in the allotropy library**

The allotropy library normalizes the unit formats that laboratory instruments write, so that output in the Allotrope Simple Model (ASM), a JSON-based standard for instrument data, uses consistent strings. The ASM schema overview in the instrument-data-to-allotrope skill of Anthropic's bio-research plugin gives three examples. The unit "cells/mL" is rewritten as "(cell/mL)", with parentheses and a singular "cell". The units "%" and "nm" pass through unchanged. A normalized value looks like this:

```json
{ "viable-cell-density": {"value": 2.5e6, "unit": "(cell/mL)"} }
```